An agent that carries your brand name, assistant name, and voice, leaves out systems you lack, and talks to your own services can be built from Claude for commerce without its Claude Code plugin. You set the branding values yourself, turn off the missing systems through configuration flags, and write an implementation of the backend interface for the shopping agent or the merchant agent. Those steps make up the by-hand route for adapting the open-source reference.